**Which plugin rules reach Cowork users**

Marcus handles IT for an accounting firm on Claude for Enterprise. Staff use Cowork on their own computers, and he wonders whether his central list of permitted plugin sources applies to them.

He set those lists in Claude Code server-managed settings, the configuration delivered from the claude.ai admin console. In a Cowork session on the user's machine, Claude Code doesn't fetch server-managed settings from that console.

The marketplace lists are still enforced another way. claude.ai itself applies the organization's `strictKnownMarketplaces` and `blockedMarketplaces` lists when a Cowork user adds a marketplace from a git repository on claude.ai, or from Cowork's **Customize** or **Plugins** page. Marcus can count on those two lists at the moment a marketplace is added in those places, but shouldn't assume his whole configuration arrives in a local Cowork session.